Crossword clues for a daily puzzle site are written through the Claude API, and the maintainer is drawing up a table of model and effort combinations to test for a lower bill. Should the most capable tier, the frontier tier above the default top row, get its own row?

Where such a tier exists, it stays outside the grid as an extension. It has repeatedly priced above the top row's medium-effort cell, so it works as a quality probe and not as a cost candidate. That placement is still tested per workload by the cost-plausibility screen, which projects each tier's low-effort cost. The screen excludes a tier only when no projection within the error band comes under the next tier down's medium cell and no token-economy evidence suggests the gap closes. When in doubt, the tier stays in the grid.